`VIDEO_SDK_TOKEN` is classed as a runtime-only value in the Android environment variables reference of the video-sdk skill in the partner-built Zoom plugin, which lives in Anthropic's knowledge-work-plugins repository. The reference sets two expectations for this Zoom Video SDK token in one line: it "should be short-lived and generated server-side."